GitHub's Secret scanning partner program, in which Anthropic is a partner, adds a layer of protection for Claude API keys that are exposed by accident. GitHub actively scans public repositories for Claude API keys. When it detects one in a public repository, it immediately notifies Anthropic. Anthropic then automatically deactivates the exposed key to prevent potential abuse, and the affected user receives a detailed email from Anthropic about the incident.